Machines at a print shop reach the internet only through a proxy, and the shop's quote-drafting tool must call Claude through it. The developer also wants to give up quickly when a connection cannot be opened and to retry once at the transport level. With the `anthropic` Python SDK 1.x, all three settings fit in the client constructor:

```python
import httpx2 as httpx
from anthropic import Anthropic, DefaultHttpxClient

client = Anthropic(
    timeout=httpx.Timeout(60.0, connect=5.0),
    http_client=DefaultHttpxClient(proxy="http://proxy.example", transport=httpx.HTTPTransport(retries=1)),
)
```

`Timeout(60.0, connect=5.0)` sets the timeout with a separate connect value, while `DefaultHttpxClient` carries the proxy URL and the transport with `retries=1`. The 0.x version of this code differed in one place: its first line was `import httpx`. Version 1.x runs on `httpx2`, the API-compatible fork of `httpx`, so the timeout and transport objects must come from it, and the alias keeps every other line intact.